**I work at a bank that uses FIS. What are FIS and Anthropic building together, and would we have to assemble it ourselves?**

According to FIS, you would not. FIS, which says it sits at the center of how money moves for thousands of financial institutions worldwide, stated that when it began building AI agents it needed a provider it could trust and that Anthropic was "the clear choice." Together, FIS said, the two companies are building an agent that compresses AML (anti-money laundering) investigations from days to minutes. Agents for credit decisioning, fraud prevention and deposit retention are to follow. FIS added that its clients "won't need to build this infrastructure themselves." The statement appears on Anthropic's Claude for financial services page.